**Handling `workflow_run.created` in a client**

`workflow_run.created` calls for three steps in a Claude Managed Agents (beta) client: track the workflow run (one execution of the agent's multi-agent program) as open, show its `name`, and measure progress against `phases`. That list is always present and can be empty. An entry has this shape:

```json
{ "id": "wrph_01Kd3b7c9", "name": "Reconcile the findings", "description": null }
```

A run's or phase's `description` is `null` when the workflow gives none: `None` in Python and Rust, `nil` in Ruby, `Optional.empty()` in Java, `""` in Go.